**Q: Paused deployment in Claude Managed Agents. Can I still run it by hand?**

Yes. A deployment in the Claude Managed Agents beta binds an agent to an environment, credentials, initial events and an optional schedule. When its `status` is `"paused"`, autonomous triggers are suppressed, so it doesn't fire on its own. Manual runs remain permitted while it is paused.

Pausing is therefore not a complete lock on the deployment: it stops automatic firing and leaves manual runs available. To find out why the deployment is paused, read `paused_reason`, which is non-null exactly when `status` is `"paused"`. A `type` of `"manual"` means the caller invoked the pause endpoint, and `"error"` means a scheduled fire recorded a failed run whose error auto-paused the deployment.